The report template of the initiating-coverage skill, in the equity-research plugin of Anthropic's anthropics/financial-services repository, asks for three elements on every chart or table. The first is a sequential number: Figure 1, Figure 2, Figure 3 and onward through the entire report. The second is a descriptive title. The third is a source line, which always sits at the bottom. The caption pattern puts them together:

```
Figure X - [Descriptive Title]
[Chart/Table/Graph content]
Source: Company data, [Firm Name] estimates.
```